A florist on a Pro plan tries to bring her seasonal flyer project over before the old design site shuts down. Every file is fine, yet the project won't budge. When a project can't move from standalone Claude Design (claude.ai/design) to Claude for a reason other than its files, the move review or results say why:

- Artifacts, Design, or Design systems are off for the organization or missing from the person's role. An organization owner has to help.
- Billing needs attention. On Pro or Max, she fixes it herself and restarts the move; on Team or Enterprise, an owner handles it.
- Another move may be running. She waits, then checks whether the project is already in Claude before starting again.
- The project is empty, and empty projects don't move.

If nothing is fixable, clicking "Download project" keeps a copy of the files.